**Three tools, three risk levels: which setting for each?**

*My Claude agent has everyday coding tools, a deploy tool I want to click "yes" on personally, and an MCP server my own team wrote. How would you set permissions?*

Claude Managed Agents (beta) has a permission policy for each case. Give the everyday tools `auto`, the recommended choice for most tools, where the server decides whether to allow a call, deny it, or ask you.

The deploy tool needs `always_ask`. `auto` can run a call without any approval, so it doesn't guarantee that you see each deploy first, whereas `always_ask` makes every call wait for you.

For your team's MCP server, `always_allow` runs calls with no check. Use it only if you trust that server.